**Questions a Microsoft 365 admin asks about Claude's sensitivity label blocking**

This Enterprise beta lets Claude Owners block chosen Microsoft Purview sensitivity labels after connecting a Microsoft Entra tenant.

**What does Claude do with the sign-in?** It checks the account's role and reads the label list. Files and email aren't read with it.

**Which Entra roles qualify?** Any one of Global Administrator, Privileged Role Administrator, Compliance Administrator, Compliance Data Administrator, Security Administrator, or Azure Information Protection Administrator works. Under Privileged Identity Management, activate it before sign-in.

**Who approves, if Microsoft asks the first time?** Global Administrators and Privileged Role Administrators can approve while connecting. Others get approval from one of them and connect again.

**Where is the connection made?** In a web browser, open "Blocked sensitivity labels" under Organization settings > Data and privacy, click "Connect tenant," and sign in. After checking the name and tenant ID, confirm promptly with "Connect tenant," since the sign-in soon expires.

**What must I check in Microsoft 365?** Claude's Microsoft 365 connector blocks only labels that Microsoft reports. Turn on co-authoring for files with sensitivity labels, PDF support, and video support if videos are labeled; otherwise SharePoint may report nothing and Claude can read the file. In Purview, include emails in the scope of each label to block on email. In a Multi-Geo tenant, run `Set-SPOTenant -EnableAIPIntegration $true` in every geo location.

**How do we verify it?** Ask Claude to open a OneDrive or SharePoint file whose blocked label doesn't apply encryption, and an email with a blocked label sent from another account. Allow a few minutes after labeling and 30 minutes after a list change. Claude should say it can't show or can't find them.